`showThinkingSummaries` is a Boolean Claude Code setting that controls whether you see summaries of Claude's extended thinking in interactive sessions. With `true`, expanding thinking with `Ctrl+O` displays the full summaries. With `false`, or when the key is unset, the Anthropic API redacts thinking blocks and Claude Code shows a collapsed stub. The default is `false`, and the key can go in any settings file.

```json
{
  "showThinkingSummaries": true
}
```